**Q: I administer our agency's tenant and got a message about a service incident with "Claude for Government" as the sender. Does Anthropic really email admins like that? What should those messages look like?**

Yes. Anthropic emails Claude for Government administrators about two kinds of things: service incidents and product updates. These messages show **Claude for Government** as the sender.

They also come from the same address as emailed sign-in links. That gives you something to compare against: if you have received an emailed sign-in link for Claude for Government, look at the address it came from. An incident notice or product update from Anthropic carries that same sending address along with the **Claude for Government** sender name.